Claude Code on the web, released by Anthropic on October 8, 2025, lets users run Claude Code in the cloud. It executes each Claude Code session in an isolated sandbox where Claude Code has full access to its server. Anthropic designed the sandbox so that sensitive credentials, such as git credentials or signing keys, never enter the sandbox environment. According to Anthropic, the user is therefore kept safe from further harm even if the code running in the sandbox is compromised.